# Code review: authorization server metadata lookup in an MCP client

This Python helper was submitted for a Model Context Protocol (MCP) client targeting specification version 2026-07-28. `fetch` is the author's own function, which returns parsed JSON or `None`.

```python
def discover(issuer, fetch):
    return fetch(issuer + "/.well-known/oauth-authorization-server")
```

**Comment 1: one URL is too few.** MCP clients must attempt multiple well-known endpoints, so that they cope with different issuer URL formats and work with both OAuth 2.0 Authorization Server Metadata and OpenID Connect Discovery 1.0. For a pathless issuer such as `https://auth.example.com`, `/.well-known/openid-configuration` must follow `/.well-known/oauth-authorization-server`.

**Comment 2: issuers with paths get the wrong URL.** For `https://auth.example.com/tenant1`, the priority order is OAuth 2.0 with path insertion, OpenID Connect with path insertion, then OpenID Connect with path appending. Appending the OAuth suffix after `/tenant1` is not among them.

**Comment 3: nothing is validated.** RFC 8414 Section 3.3 or OpenID Connect Discovery Section 4.3 validation is required. The document's `issuer` must be identical to the issuer identifier that built the URL, and otherwise the metadata must not be used.

```python
from urllib.parse import urlsplit

def discover(issuer, fetch):
    parts = urlsplit(issuer)
    base, path = f"{parts.scheme}://{parts.netloc}", parts.path
    urls = [
        f"{base}/.well-known/oauth-authorization-server{path}",
        f"{base}/.well-known/openid-configuration{path}",
    ]
    if path:
        urls.append(f"{base}{path}/.well-known/openid-configuration")
    for url in urls:
        doc = fetch(url)
        if doc is None:
            continue
        if doc.get("issuer") != issuer:
            raise ValueError("issuer mismatch")
        return doc
    return None
```

For the `tenant1` issuer, the revision tries `https://auth.example.com/.well-known/oauth-authorization-server/tenant1`, then `https://auth.example.com/.well-known/openid-configuration/tenant1`, then `https://auth.example.com/tenant1/.well-known/openid-configuration`.